The operations dashboard at a ski resort shows a card for every agent session that drafts lift-maintenance schedules. One field, "storage location", is blank, and the developer has a ticket to make it an editable dropdown. The sessions are Claude Managed Agents sessions on Claude Platform on AWS.

That field corresponds to workspace geo, the setting for where data is stored at rest and where endpoint processing such as code execution occurs. On Claude Platform on AWS it is not configurable, and Managed Agents sessions there run with workspace geo `"us"`. A fixed label showing `"us"` is accurate, while a dropdown would have nothing to change.

Where the model runs is an independent setting. It is controlled by `inference_geo`, pinned in the agent's model configuration or overridden when a session is created.